**If I ask Claude Sonnet 5 to pull order numbers from emails, will it also guess that I want shipping dates and toss them in?**

No. Claude Sonnet 5 doesn't infer requests that you never made, so shipping dates need to be listed in the prompt if you want them.

For your job, that works in your favor. Literal reading brings precision, and Claude Sonnet 5 generally performs better in three kinds of work because of it: structured extraction, pipelines that need predictable behavior, and API use cases whose prompts have been carefully tuned. Name every field that the downstream code expects. The literalism is particularly noticeable at lower levels of the effort parameter, the setting that trades capability for speed and cost.